**My GPL tool runs interactively in a terminal. Must it literally implement `show w` and `show c`?**

No, those commands are hypothetical, and yours might be different. The appendix of the GNU General Public License v3.0 advises that a program doing terminal interaction output a short notice like this when it starts in an interactive mode:

```
<program> Copyright (C) <year> <name of author>
This program comes with ABSOLUTELY NO WARRANTY; for details type 'show w'. This is free software, and you are welcome to redistribute it under certain conditions; type 'show c' for details.
```

The commands 'show w' and 'show c' should show the appropriate parts of the General Public License. For a GUI interface, you would use an "about box" instead. The anthropics/skills repository reproduces this appendix in THIRD_PARTY_NOTICES.md for FFmpeg 7.0.2.